Jotform Sign is a plugin listed in the Claude marketplace. It lets a user create, share, and edit e-signature documents, meaning documents that are signed electronically, right inside Claude. Its marketplace page carries the tagline "Create, share, and edit e-signature documents right inside Claude" and an "Add to Claude" link for adding it.